Slack guests are the reason to review a Claude Tag Terraform configuration before applying it. A channel or workspace may store a guest policy of `restrict`, and wiping that value can allow Claude to reply with a guest present in the channel. Terraform wipes it whenever the setting is absent from `settings`. The setting to declare is `guest_policy`. Look up its syntax in the `anthropics/anthropic` Terraform Registry docs, because the object used by the Claude Tag API (beta, Claude Enterprise only) isn't the form that Terraform takes.